Kai, a cybersecurity startup, chose Claude after side-by-side model tests on representative tasks from Continuous Threat Exposure Management (CTEM), the process of identifying, prioritizing, validating, and remediating exposures. The team measured extraction accuracy, schema compliance, hallucination rate, latency, cost, and how much human cleanup each result required. CTO Damiano Bolzoni said, "What stood out about Claude was its consistency." Kai's platform routes its analysis across Claude Sonnet and Opus models.